**From purpose to variable name on a self-hosted Claude Managed Agents server**

Encrypting the secrets that a self-hosted Claude Managed Agents server stores is the job of `CMA_STORE__CREDENTIALS_ENCRYPTION_KEY`. For model calls, the server uses a Claude API key, kept in `ANTHROPIC_API_KEY`. Your applications send a different key, the server API key in `CMA_SERVER__API_KEY`. The PostgreSQL database needs a password, `CMA_PG_PASSWORD`, and a role name, `CMA_PG_USER`, whose absence keeps the stack from starting. All five live in the Compose stack's `.env` file.